Valid parameters do not rule out a 400 when reading messages from a very large local session through the Compliance API. (A local session runs on a user's machine; a remote one runs in the cloud.) The local session messages endpoint may answer that one page of the transcript is too large to read, and sending the identical request again is not the right response. Clients recognize this case when `error.details.error_code` equals `transcript_page_read_limit_exceeded`.